The CarGurus plugin for Claude provides two tools, both named on its Claude marketplace page. One is `vehicle-listing-detail` and the other is `vehicle-listing-search`. The plugin as a whole is for finding, buying and researching cars, and it lets users search vehicle listings and explore the ones that match what they described.